A support lead at a bicycle retailer wants colleagues to type questions to a Zoom bot and get an AI-written answer back in the chat. His developer asks how little wiring is needed between the incoming question and the model.

The partner-built Zoom plugin's Team Chat skill, in Anthropic's knowledge-work-plugins repository, shows an LLM integration pattern for the Zoom Chatbot API. It handles `bot_notification`, the webhook event fired when a user messages the bot or uses a slash command. The handler takes `toJid`, `cmd` and `accountId` from the payload. Since `cmd` is the user's input, it is passed to the LLM through `callClaude(cmd)`, and the result is returned as a plain-text `message` component:

```javascript
case 'bot_notification': {
  const { toJid, cmd, accountId } = payload;

  // 1. Call your LLM
  const llmResponse = await callClaude(cmd);

  // 2. Send response back
  await sendChatbotMessage(toJid, accountId, {
    body: [{ type: 'message', text: llmResponse }]
  });
}
```

The skill's `examples/llm-integration.md` guide covers the topic further.